Raw JSON Schema is accepted by `betaTool()` in Anthropic's TypeScript SDK and by `@beta_tool` in the Python SDK, so the tool runner (beta) for the Claude API requires neither Zod nor Pydantic. The other SDKs with a runner define tools through plain structs, maps or classes. Existing JSON Schema tool definitions are therefore no reason to drop to a manual agentic loop.